Someone checking which parts of a Salesforce plugin for Claude Code run on their own machine will find three items labeled that way in its marketplace listing. One is Salesforce API Context, another is Salesforce LSP, and the third is Salesforce Metadata Experts. Each runs on the user's computer, and all three ship with the Salesforce Development plugin.